A genealogy research app plans a feature for next month: an email to the customer when a research session pauses because it has reached its spending cap. The developer intends to ship the email code first, tick the matching notification afterwards, and then message everyone whose session paused earlier.

That order loses the earlier pauses. A Claude Managed Agents webhook endpoint receives only the `data.type` values it is subscribed to, and the subscription has to exist at the moment the event is emitted. An event emitted while nothing was subscribed is never delivered, and a later subscription does not backfill it.

The developer should subscribe to `session.budget_reached` now, in the Console under Manage -> Webhooks, before the type is needed; there is no programmatic endpoint-management API yet. Pauses that predate the subscription can be found only from the sessions and their events.